**Request and response bodies with the self-hosted Agent Proxy**

Today, the checks that Claude Code's self-hosted Agent Proxy sends to Anthropic to describe a session's requests leave out request and response bodies. Bodies travel directly between the proxy and the host, except in GitHub traffic that the proxy relays to Anthropic. When the host belongs to Anthropic, such as one allowed by default, the request and its body reach Anthropic or the provider serving the site. A third-party provider serves `code.claude.com/docs` and `claude.com/docs`, for example.